**`usage` under automatic resuming**

The `usage` field reports the total of the turn when the Claude SDK automatically resumes a request that enables Resumable Messages, the beta feature (header `resumption-2026-10-08`) that continues a paused turn with a token. The exception is a turn served by more than one model. In that case `usage` covers the last model only, while `usage.iterations` covers all the models that served the turn.